# Runbook: an observable batch inventory script in PHP

**Task.** Print the ID of every message batch with the Anthropic PHP SDK, and make the resulting Claude API traffic visible.

**Step 1: turn on spans.** Register an OpenTelemetry tracer provider in the application. With a provider registered, the SDK emits one span for each request it sends.

**Step 2: tag outgoing requests.** The `middleware` request option runs your code around every HTTP request. It accepts callables taking the request and `$next`, or instances of `Anthropic\Middleware`.

```php
use Anthropic\Middleware;
use Psr\Http\Message\RequestInterface;
use Psr\Http\Message\ResponseInterface;

final class TracingMiddleware implements Middleware
{
    public function handle(RequestInterface $request, \Closure $next): ResponseInterface
    {
        return $next($request->withHeader('x-trace-id', bin2hex(random_bytes(8))));
    }
}

$client = new Client(requestOptions: ['middleware' => [new TracingMiddleware()]]);
```

**Step 3: list everything.** List methods are paginated, and the page object fetches later pages for you.

```php
$page = $client->beta->messages->batches->list(limit: 20);

foreach ($page->pagingEachItem() as $item) {
    echo $item->id, PHP_EOL;
}
```

`pagingEachItem()` yields the current page's items and those of every following page, making additional network requests as needed. For a look at the current page alone, loop over `$page->getItems()`.

**Reading the results.** Several trace IDs per run are normal. Later pages are separate requests, and the middleware runs once per HTTP attempt inside the SDK's retry loop, so a retried request gets a newly generated `x-trace-id`. If you want per-attempt bookkeeping, keep it out of the request's `Anthropic\RequestOptions`: every retry and every middleware shares that object, and it must be treated as read-only.